The final step of a translation bureau's pipeline closes the ticket as soon as the glossary plugin's upload returns successfully. That check is too weak for the Claude Enterprise Plugins API. Even when a plugin is not pinned to a chosen version, an upload is on rare occasions stored without being served. This can happen while a version saved in claude.ai waits for its scan.

The reliable test reads the plugin and compares IDs, shown here with the Python SDK:

```python
import anthropic

client = anthropic.Anthropic()

uploaded_id = "pluginver_01Jd5sK2nQ8wE4rT6yU1iO3p"  # id from the upload response
plugin = client.organization.plugins.retrieve("plugin_01Hq3vX8kZcN2mB7pR4tY9wL")
print(plugin.served_version_id == uploaded_id)
```

On a mismatch, setting `served_version_id` to the new version serves it. That request also pins the plugin, so later uploads stop being served automatically, and the pin cannot be removed.